The operations manager of an event staffing agency is preparing for a busy week. She needs to see who is scheduled and which clients are currently on the books, and she wants to ask in ordinary sentences without building a report.

With the Celayix plugin from the Claude marketplace, she can. The plugin connects her LLM (large language model) to the hosted Celayix MCP server, through which the model reaches Celayix workforce management data. Once connected, she asks natural questions, for example:

```
show shifts for next week
```

```
who are our active customers?
```

The connection requires authenticating once with a Celayix MCP token, generated via the Celayix Token API. After that, questions about shifts, customers, sites, services, employees, time off and qualifications go to the model as plain language.